A QA engineer has been asked to turn an old test suite into something that can grade a rewrite in a different language, and she needs a method.

Anthropic's July 16, 2026 code migration guide calls this evaluator the judge and builds it in three steps. First, categorize the existing tests, using Claude to identify which can be expressed as external calls and which depend on internals that won't port. Second, rewrite the external-facing tests as assertions that run against both the original and the port, with adversarial agents verifying that the rewrites don't weaken the assertions. Third, validate the judge: confirm it passes on the original code, then confirm it fails on deliberately broken code. As the guide puts it, "a judge that doesn't catch breakage isn't a judge."